A property manager wants something to happen overnight whenever a maintenance ticket comes in, even when nobody is talking to Claude. She cares only about open tickets and worries about paying for all of them.

That need calls for a Zap, a standing automation on Zapier's side that runs without Claude. The Zapier reference in the build-connector skill of Anthropic's Small Business plugin says Zap billing works differently: every action step that runs on every record that gets through is a task, so steps are counted per event. Its fix is a Filter by Zapier step placed immediately after the trigger, before any action that costs a task, set to the narrowest condition the scope defines. For her, that condition is open tickets. Filtered-out runs are cheaper than full runs, and the reference calls the filter the single biggest lever on the monthly bill.